**Decision guide: should this inquiry get a reply?**

The speed-to-lead skill in Anthropic's Small Business plugin drafts quick responses to inbound inquiries. Its gotchas file describes three situations where the obvious choice about replying is the wrong one.

**Is the volume abnormal? Stop and ask.** Dozens of submissions can come from a broken web form or a bot. The skill's rule is that volume anomalies always stop and ask the owner, in every mode. The file's example hazard is 32 replies leaving the owner's domain in one hour, which destroys their sending reputation and affects real customer mail for months afterward. Its sample message to the owner reads:

```
32 inquiries overnight, 6x normal, 19 near-identical. Looks like a form loop
or a bot. I haven't replied to any — want me to send the 3 that look real?
```

**Has someone at the business already answered? Leave it alone.** The skill's own log is not the test, so Claude is told to check the thread itself. Where a colleague has replied, Claude should add nothing and note the inquiry in the digest, the summary the owner reviews. An automated message landing under a human answer looks disorganized to the prospect and undermines the colleague who handled it.

**Is the request outside what the business does? Reply anyway.** Sorting it as out of scope and sending nothing reads as ignoring the prospect. In a small market, that produces the review saying "nobody ever got back to me." The skill calls for a short, honest answer, which can name another provider, and the gotchas file says that owners consistently report referral flow coming back from these replies.